**Q: Any real examples of malicious packages or models hitting AI tooling?**

Anthropic's "Zero Trust for AI Agents" guide gives two in its discussion of tool and framework supply chain risks, which affect MCP (Model Context Protocol) servers, API integrations and agent frameworks.

One is the PyTorch dependency confusion attack, which demonstrated how malicious packages can exfiltrate sensitive data, including SSH keys, during installation. The other is the discovery by security researchers of approximately 100 malicious AI models on major platforms. Among them were models that initiate reverse shell connections when they are loaded.